A coworker warned Amara, a bookkeeper, that getting into Claude for Excel means copying a value from a web page and pasting it into the side panel. She is signing in with her Claude account, and no such page appears, so she wonders whether something broke.

Nothing did. Claude account sign-in for the Office add-ins uses the OAuth 2.0 device authorization grant (RFC 8628) in place of a redirect. The add-in asks `claude.ai` for a one-time sign-in code, shows it in the task pane, and sends Amara to `claude.ai` in her browser. It waits while she approves there, then fetches access and refresh tokens straight from the `claude.ai` token endpoint.

No authorization code or token travels through `pivot.claude.ai` during this sign-in, and she has nothing to paste. The paste step belongs to Google sign-in for Vertex AI and to MCP connector authorization.